Product teams that need to turn scattered customer feedback into something a roadmap review can act on have a short Claude Cowork workflow available. In roughly 10 minutes, Claude groups the feedback into themes, counts them, attaches a quote to each, and writes a single-page Voice of Customer brief summarizing what customers are saying. Claude Academy publishes this workflow under the title "Feedback synthesis to prioritized themes."